**"Manage" under Total seats in Claude Enterprise**

The "Manage" button under Total seats lets Owners and Primary Owners of a Claude Enterprise organization self-serve additional seats. It is found in Organization settings > Organization and access. This option applies after the organization's initial setup, for example once a migration from a Team plan has been provisioned and more seats turn out to be needed.